**Telling Claude how to handle channel events**

Events from a Claude Code channel reach Claude in `<channel>` tags, and the server's author can explain them up front: which events will come, how to read the tag attributes, whether an answer is expected, and for replies, which tool to call and which attribute (such as `chat_id`) to return. Claude receives that text as context at the moment the MCP server connects. It goes in the `Server` constructor's `instructions` string, which is recommended for channels (research preview). A one-way channel in TypeScript might use:

```ts
instructions: 'Events from the webhook channel arrive as <channel source="webhook" ...>. They are one-way: read them and act, no reply expected.',
```